**Finding a Skill's origin in the Claude API**

Skills in the Claude API can have four origins. One written by the platform user stays private to that user's workspace and is marked `"custom"`. One that Anthropic publishes as shared and read-only is marked `"anthropic"`, while Anthropic's sample Skills are marked `"anthropic_example"`. A Skill resolved from an installed plugin is marked `"plugin"`. The origin is reported as an object such as `{"type": "custom"}` in the `source` field of the `BetaSkill` object, the return type of the beta Create Skill endpoint.